**Prefill on Claude Opus 5.6: supported?**

No. Prefill means ending the `messages` list with an assistant turn that you wrote yourself, so that the model continues from it. Claude Opus 5.6 returns a 400 error for a Messages API request that ends with a prefilled assistant turn. Expect to hit this when migrating code written for Claude Opus 4.5 or Claude Opus 4.1.

You have two replacements. Structured outputs fit the case where the prefill was there to get JSON that matches a schema. System prompt instructions are the other option: state how the reply should look in the `system` prompt, and remove the trailing assistant turn from the request.